**Do I have to tell Claude Code which tool to use?**

*I'm new to Claude Code and just found the long list of built-in tools: Bash, Read, Edit, WebFetch and so on. Should I be writing "use the Grep tool" in my prompts?*

Usually not. For the most part, Claude decides when to call its built-in tools, so you describe the job and let it choose. A prompt such as "find where we parse dates and fix the timezone bug" doesn't need any tool named in it.

The exact tool names matter when you configure Claude Code. You type them in permission rules, such as `permissions.allow` and `permissions.deny` in settings, in a subagent's tool list, and in hook matchers. Those places control which tools Claude can use and when it asks first.